**I set `resumption` to type `enabled` in my Messages API request. Anything else needed before Claude will give me a token for a long response?**

Yes, the request also needs a beta header. Resumable Messages are in beta, and the required header is:

```
anthropic-beta: resumption-2026-10-08
```

Beta headers are how the Claude API gives you access to experimental features and new model capabilities before they become part of the standard API. A request that enables Resumable Messages carries this header together with your user message and `resumption` of type `enabled`. The feature is intended for long responses, so a short response might not get a resumption token even with the header in place.